Before each retired agent leaves her team's roster, data engineer Priya copies its settings by hand into a wiki page. She would like a table that stores what the API hands back when a Claude Managed Agents agent is retired, and she needs column names.

The example 200 response of the beta Archive Agent endpoint of the Claude API, `POST /v1/agents/{agent_id}/archive`, is an agent object with sixteen top-level fields: `id`, `archived_at`, `created_at`, `description`, `execution_identity`, `mcp_servers`, `metadata`, `model`, `multiagent`, `name`, `skills`, `system`, `tools`, `type`, `updated_at` and `version`.

The example `id` is `agent_011CZkYpogX7uDKUyvBTophP`, and `created_at` is a timestamp, `2026-03-15T10:00:00Z`. The example shows `null` for `archived_at` and `multiagent`, so Priya lets those columns be empty. She stores `mcp_servers`, `skills` and `tools` as arrays, and `execution_identity`, `metadata` and `model` as nested objects.